The ticket at a chain of climbing gyms was closed as soon as the deploy command returned. The team had updated the software linking Claude to its class-booking system on one cluster and forgotten a second copy running elsewhere.

Two things were missed. An MCP tunnel upgrade in Claude Enterprise is done for each install of the tunnel stack, the software deployed with Helm or Docker Compose, so the second copy needs the same steps. The sequence also does not end when the change is applied.

For every install, the steps are:

1. Verify the release.
2. Rebuild any images that had a forward proxy's CA added.
3. Prepare the new release.
4. Apply the change.
5. Test the tunnel with a tool call.

The team should reopen the ticket, test the first install with a tool call, and run all five steps on the second.